**Decision Guide: Does Bling MCP Fit Your Operation?**

Bling MCP is a plugin in the Claude marketplace that works with a Bling ERP account. Five questions help in deciding whether to add it.

**Are you in the intended audience?** The plugin is aimed at e-commerce sellers, multi-channel merchants and developers who depend on Claude to manage, analyze and automate the daily operations of their business.

**Do you want workflows that are ready from the start?** Bling MCP includes pre-built business skills, meaning ready-to-use workflows. Daily Retail Cockpit, Stockout Radar and Financial Health diagnostics are among them.

**Does session cost matter to you?** The marketplace listing describes a token-efficient design. By its account, the plugin offers a curated set of 49 targeted commands, designed to minimize token usage and keep AI sessions cost-effective.

**Do you deal with contacts, proposals or purchasing?** The tools cover contacts with `createContact` and `getContact`, proposals with `createProposal` and `getProposal`, and purchase orders with `createPurchaseOrder` and `getPurchaseOrder`. Company data has the tool `getCompanyBasicData`.

**How is access controlled?** According to the listing, signing in requires a direct OAuth login, which respects the user's existing permissions and LGPD privacy standards. The listing adds that ERP data remains secure with Bling as the single source of truth.